An unclear photo is never grounds for asserting a diagnosis, and an inference yields to a tolerance the manufacturer has stated. These two rules govern how the Claude for Manufacturing breakdown-diagnosis skill handles images and manuals. Photos are examined for leaks, wear, visible damage, part numbers on the component that failed and readings on the machine's display, and Claude describes what can be seen. The fault code and symptom are looked up in the manufacturer's troubleshooting tree, with the page cited.